**Workspace trust and project allow rules in Claude Code**

A project can carry Claude Code settings in `.claude/settings.json` and `.claude/settings.local.json`. Two kinds of entry in those files wait for workspace trust, which you grant by accepting the trust dialog: `permissions.allow` rules and `permissions.additionalDirectories` entries. Until then Claude Code leaves them unapplied and warns that "this workspace has not been trusted". The count, setting name and file in the message vary with your configuration. Rules under `deny` and `ask` are unaffected.

Trust can be granted in two ways. The first is to run `claude` interactively in the directory and accept the dialog. Non-interactive mode, started with `-p`, shows no dialog, so there you set `hasTrustDialogAccepted` to `true` in `~/.claude.json`, under the exact `projects` key that the warning prints.

The handling of `.claude/settings.local.json` has depended on the version. Versions 2.1.196 through 2.1.199 treated your own copy of that file as if a repository had supplied it when you started outside a git repository or in your home directory. Updating to v2.1.200 or later is the fix for that behavior.

On v2.1.207 and later, an update alone doesn't clear the warning in an untrusted folder outside a git repository. To establish that a folder isn't inside a repository, Claude Code has to run git, and it runs that check only after the trust dialog has been accepted. Accepting the dialog is therefore the step that works. Your home directory and any other configuration home are exempt and don't wait for the dialog.